**Which text to show as a conversation's name**

A freelance developer, Tomás, wrote a terminal menu that lists his earlier agent conversations. He printed only the title field, and some rows came out as `None`.

In the Python Agent SDK, the `SDKSessionInfo` objects returned by `list_sessions()` have two title-like properties. `summary` is the session's display title and is always a `str`. It holds the custom title, the most recent prompt, an auto-generated summary, or the first prompt. `custom_title` is narrower: it holds the title that the user set, or the auto-generated title when none is set, and its type is `str | None`.

A menu row needs `summary`. Tomás should also avoid treating a filled `custom_title` as proof that a person chose the name, since it can be auto-generated.

```python
from claude_agent_sdk import list_sessions

for session in list_sessions(limit=5):
    print(session.summary, "|", session.custom_title)
```